**Vaults in Claude Managed Agents are only for MCP servers, right? My agent's script calls a weather API directly and needs a key.**

Vaults cover that case too. Besides MCP credentials, they hold `environment_variable` credentials for non-MCP services: CLIs, SDKs and direct API calls like yours. Store the key as that kind of credential and attach the vault to the session through `vault_ids`.

The real value is substituted at egress, meaning as the request leaves the sandbox. Inside the sandbox, the script sees only a placeholder. There is one exception to keep in mind: if a service sends the secret back in its response, the sandbox does see it.